**Q: When Claude Code's privacy mod reads a script to check it for my email, what happens with symlinks or files it can't open?**

The mod's hook runs before any approval, so it follows no link that its walk sees. It walks each name's components from the working directory with `$.fs.list` and reads a plain file only if none of them is a link. One gap remains: a link swapped in by a process already writing the folder isn't covered. A file that cannot be read because it is missing, over 4 MiB or on a network path is treated as holding nothing, and the call goes on. A file the engine could not hold as its rules checked it (`UNHELD`, `RULES_MOVED`) is refused, in words of its own.